**Keeping tool choice clear as a custom tool library grows**

Once the custom tools of a Claude Managed Agents (beta) agent cover several services or resources, their names should show which resource each one touches. Putting the resource first does this: `storage_read` reads as a storage operation, and `db_query` reads as a database one. Selection stays unambiguous even as more tools are added. The practice is called namespacing of tool names.